After rolling out an upgrade, an IT administrator named Sofia notices a tool server loading that her approved list had always kept out. The server is written into the organization's `managed-mcp.json` file, and nobody edited the list.

The reason is a change in Claude Code 2.1.259. That release changed `allowedMcpServers`, the allowlist for MCP servers, to govern only the servers that users add. A literal `managed-mcp.json` server that the allowlist used to filter out therefore loads on upgrade.

To keep such a server off, Sofia uses `deniedMcpServers`. Leaving the server out of `allowedMcpServers` no longer blocks it as of 2.1.259, though the allowlist continues to govern any servers that users add themselves.